Suppose Claude Code responds properly to a version check, yet some other part of it is misbehaving and the usual installation and login fixes haven't solved it. An automated diagnostic report is available for that case. The condition is that `claude --version` runs successfully; once it does, the shell command that generates the diagnostic report is `claude doctor`.